Resolution rates of 80-90% were reached by customer support agents in financial services that could take on complex workloads with limited human intervention, according to Anthropic's guide "Building Effective AI Agents." Employees were thereby freed for strategic work such as building relationships. The deployment used Claude in a support agent that interprets a customer's query in its context and carries out standard operating procedures, and the company responsible was Gradient Labs, a builder of customer operations agents.